**Picking a level for serious MCP log events**

A complete system failure leaves the system unusable, and a Model Context Protocol (MCP) server reports that state at the top severity, `emergency`. Detected data corruption demands immediate action, which is the meaning of `alert`. The failure of a system component is a critical condition and maps to `critical`, while a failed operation is an error condition logged as `error`. Together these form the upper half of the severity scale in MCP Logging, which was deprecated in protocol version `2026-07-28`.